**Mapping out the cases for a repeated create request**

*I'm drafting a runbook. On-call sends Create a plugin a second time after a lost response from the Claude Platform Plugins API. How many results do I need to document?*

Three:

- **Success.** The first attempt almost certainly stored nothing. Carry on with the new response.
- **`409 plugin_name_taken`.** A plugin with that name exists, so inspect it. If the response has `details.plugin_id`, get that plugin and continue with it only if it is yours and its `created_at` is not earlier than the first attempt, allowing for clock difference.
- **Anything else.** Handle it as any other failed upload. For example, fix the cause of a `400`, wait for `retry-after` on a `429`, and check again after a `5xx`.